**Q: I'm new to the email-agent demo in claude-agent-sdk-demos and I learn best by reading finished code. Are there sample one-click actions I can look at?**

There are three. The demo's action-creator skill, which guides Claude in writing actions (TypeScript templates that run an email operation when the user clicks a button in chat), points to template files that illustrate common patterns:

- `templates/send-payment-reminder.ts` sends invoice reminders to a specific vendor.
- `templates/forward-bug-report.ts` forwards bugs to engineering with AI analysis.
- `templates/archive-old-newsletters.ts` archives newsletters from specific sources.

Choose by the job you have in mind. The payment reminder covers sending to one known recipient, the bug report adds AI analysis to a forward, and the newsletter file deals with archiving.